The Claude Android app is Anthropic's mobile application for using Claude on Android devices. Anthropic announced it on July 16, 2024. With that announcement, Claude was available on three platforms: the web, iOS and Android. Anthropic described the Android release as carrying full vision, multilingual and reasoning capabilities, and said the app works just like Claude on iOS and the web.